# Design note: a Claude Code plugin's files, from download to deletion

This note follows the files of a Claude Code plugin through their time on disk. A plugin comes from a marketplace, a catalog with an entry for each plugin.

**Arrival.** Two separate pins can constrain what is installed. A marketplace entry with an `archive` source can pin it to a `sha256` digest. If the digest of the downloaded file differs, Claude Code refuses to install and reports "Plugin archive integrity check failed". The community catalog's commit SHA pin does a different job: it selects which git commit to check out.

**Installed copy.** An installed plugin is stored at `~/.claude/plugins/cache/<marketplace>/<plugin>/<version>/`. Running `claude plugin details <plugin name>` in the shell prints that copy's `Component inventory`, the listing of its skills and commands, agents, hooks, and MCP and LSP servers.

**Uninstall.** `claude plugin uninstall` treats two kinds of files differently.

| Files | What happens |
| :- | :- |
| Persistent data directory | Deleted by default when the plugin's only remaining installation is uninstalled. `--keep-data` is one of the cases where it is kept. |
| Cached plugin files | Left under `~/.claude/plugins/cache/` for at least 14 days before a background sweep removes them. |

The sweep has an exception. Once the last plugin has been uninstalled, orphaned directories remain in the cache until another plugin is installed.

**Immediate deletion.** Anyone who wants the cached files gone without waiting removes the plugin's directory, `~/.claude/plugins/cache/<marketplace>/<plugin>/`, by hand.